The `last_error` field of an Anthropic telemetry destination, found in `delivery_health.traces` of the Terraform data source `anthropic_beta_telemetry_destination`, describes the most recent failed delivery of spans with a message such as `TLS failure` or `HTTP error (status 503)`. Four things never appear in it: the endpoint's response body, a header value, a network address, and TLS details.